Only certain patent claims are licensed when someone contributes to Claude for Legal: those the Contributor can license and that the Contribution necessarily infringes, alone or combined with the Anthropic product (the "Work") to which it was submitted. For those claims, Anthropic, PBC and recipients of its distributed software may make, have made, use, offer to sell, sell, import, and otherwise transfer the Work. The grant is perpetual, worldwide, non-exclusive, no-charge, royalty-free, and irrevocable apart from an exception stated in the same clause, which is section 3 (Grant of Patent License) of the Individual Contributor License Agreement v2.2.